**Q: I watched a demo of a lawyer briefing questions in Claude Cowork, but I can't find Cowork anywhere in my Claude. Am I locked out of that workflow?**

You can still use it. If you don't see Cowork, start a new conversation in Claude and follow the same steps there. That covers the whole legal question briefing workflow: adding the Legal plugin and tailoring its `/brief` skill to your team, putting `/brief` on a morning schedule for a daily memo, running it on individual questions for answers with citations, checking the cited source line yourself, and using connectors to your messaging and project-management tools to draft the reply and close the ticket.